# Comparison: Claude in Transactional and Litigation Practices

Anthropic's guide "Claude for the legal industry" describes how two kinds of law practice might use Claude. It presents both lists as illustrative rather than exhaustive.

| | Transactional | Litigation and disputes |
|---|---|---|
| Nature of the work | Documents that follow standard formats, with partner-led review | Huge volumes of unstructured material on tight timelines |
| What the guide says Claude can do | Compress diligence cycles and improve coverage | Shorten review cycles and improve consistency |

For transactional teams, the listed uses are M&A diligence document review and summary memos, pitch book preparation and competitive analysis, comparable transaction analysis, drafting of CIMs (confidential information memoranda) and offering documents, and closing checklist tracking.

Litigators get a different list: discovery document review and privilege coding, deposition preparation and witness summaries, brief drafting and citation checking, pleadings analysis and motion drafting, and expert report review.

The two practices share one pattern that the guide applies to legal teams generally. The work they tend to bring to Claude first is heavy in documents and standard in shape, and a person reviews it before it ships. Claude takes on drafting so that reviewers can concentrate on judgment, for example client counseling and final contract review.

The guide's advice on choosing pilot work follows the same pattern. A law firm might start with diligence document review or first-draft research memos, while an in-house team might start with NDA triage or privacy impact assessment (PIA) drafting. The guide cautions against piloting Claude on novel or high-stakes matters unless strong human review is in place.